An SSH session in Claude Desktop runs Claude Code on a remote machine, so its task can keep running when you close your laptop, go offline, or quit Desktop. Several events end the task. It stops if you archive or delete the session while Desktop is connected, if the remote machine restarts, or if that machine ends your processes when your SSH connection closes.